**Glossary: names you store in an Inference hooks integration**

Inference hooks are available only to Claude Enterprise organizations. The terms below appear when you design the record keeping for an integration.

**AI security server.** The HTTPS service you build. Anthropic sends it a signed `POST` for each governed request, and it replies with an allow or deny verdict.

**`webhook-id`.** A request header whose value is unique to one delivery. Anthropic retries once, after 100ms, and only when the connection attempt fails; that retry repeats the header's original value. Deduplicate on it, because it is the idempotency key for deliveries.

**`request_id`.** A field in the request body that always equals `webhook-id`. Code that has the headers can use one, and code that has only the parsed body can use the other, with the same result.

**Verdict record.** Your own stored copy of a decision. When you keep such records, make `webhook-id` their key. The first attempt and a connection-failure retry then resolve to a single entry.

**`reference_id`.** A value that travels the opposite way from `webhook-id`: your server returns it to Anthropic. It is what links the Activity Feed to your verdict records.

**`inference_hooks_request_denied`.** The compliance activity that Anthropic writes for every denial. It carries the `reference_id` your server returned for that request and appears in the Activity Feed.

A verdict record therefore holds two identifiers with separate jobs. The `webhook-id` identifies the delivery and prevents duplicates, while the `reference_id` is the value you match against denial activities.